During code review at a ski rental platform, someone notices that a C# tool passes a beta value on the call that links a bucket to a workspace but on none of the calls that register the bucket. The reviewer marks it as inconsistent.

The code is correct for customer-owned storage in Enterprise Frontier Safeguards (EFS, in beta). The Anthropic C# SDK, like the other Anthropic SDKs, sends your credential and the `anthropic-version` header for you. On requests for External Storage, Anthropic's record of your bucket, it adds `anthropic-beta: efs-2026-10-01` as well. Workspace requests that set `inference_data_privacy` get no such help. Attaching and detaching a bucket are requests of that kind, so the developer has to pass `efs-2026-10-01` to the SDK explicitly there. The author leaves the registration calls alone and keeps the value on attach and detach.